Three outcomes are possible when a Claude Managed Agents (beta) agent calls one of your custom tools: run it right away, get a decision and report it first, or leave it unrun. In the middle case the client sends a `user.tool_confirmation` and executes the tool only if the call was approved. The field on the `agent.custom_tool_use` event that selects among them is `evaluated_permission`: `allow` runs, `ask` confirms first, and anything else doesn't run. This Python version uses your own `approved_by_user` and `call_tool` functions.

```python
permission = event.evaluated_permission
allowed = permission == "allow"
if permission == "ask":
    allowed = approved_by_user(event.name, event.input)
    client.beta.sessions.events.send(
        session_id,
        events=[
            {
                "type": "user.tool_confirmation",
                "tool_use_id": event.id,
                "result": "allow" if allowed else "deny",
            },
        ],
    )
if allowed:
    result = call_tool(event.name, event.input)
```